`SendMessage` is the tool Claude uses in Claude Code to send a message to another agent. In auto mode, outside Code Mode, the classifier model reviews these messages before Claude Code delivers them. The same review runs in plan mode while the classifier reviews commands there. A message can skip the review if an allow rule matches `SendMessage` or a `PreToolUse` hook returns `"allow"`. The review requires Claude Code v2.1.222 or later.